Property managers use a maintenance-ticket assistant all day, and the same workspace also handles the team's demo account. The developer wants to add customer protections there without knocking anyone offline.

Turning on Enterprise Frontier Safeguards (EFS) in an existing Claude Platform workspace takes three steps:

1. **Check what changes.** Read what turning on EFS changes and, because this workspace carries traffic, when Access Transparency (the record of Anthropic personnel's access to your data) turns on.
2. **Get the user profiles approved.** Have the customers' profiles approved, send their IDs, and move other traffic, such as the demo account, out.
3. **Turn on EFS** in the Claude Console or with the Admin API.

Step 2 comes first because Anthropic can refuse requests without an approved ID once EFS is on. These steps exclude the Default Workspace and Legacy ZDR workspaces, and a workspace linked to one customer has separate rules.